**I want Claude Opus 5 to speak up when my plan is bad, but still carry out my plan. How do I phrase that?**

Put this sentence in your scope instructions:

```text
If the request seems mistaken or a better approach exists, say so in a sentence and continue with the task as asked rather than quietly narrowing, widening, or transforming it.
```

Claude Opus 5 can apply its own judgment about what a task should be, and it can add steps that weren't requested. The sentence asks for two things: a brief, visible objection, followed by the work as you specified it. It names three forms of silent reshaping to avoid, which are making the task smaller, making it larger, and turning it into a different task. You see the concern and can decide whether to change the request.